According to the 3-statement-model skill in Anthropic's anthropics/financial-services repository, financial model templates often use named ranges, which are cells referred to by a name, for key inputs and outputs. Common ones are revenue growth rates, cost percentages, key outputs (Net Income, EBITDA, Total Debt, Cash) and the scenario selector cell. The skill tells Claude to review the existing named ranges before entering data, using Formulas → Name Manager in Excel, and to enter inputs in cells that feed into those ranges.